**A Cowork project for recurring hiring**

A Cowork project keeps templates and instructions attached, which suits people who open roles regularly in Claude Cowork. For hiring, the project is created from the parent Hiring folder, the one that holds individual role folders such as `Senior-PM-Growth`. With the project in place, files like the role spec template and the user's instructions stay attached for later intakes.